`maxEffortLevel` is a Claude Code managed setting that caps the effort level on the client. It works on any plan and with any provider, including Amazon Bedrock, Google Cloud's Agent Platform, and Microsoft Foundry. It is one of two ways an organization can limit effort in Claude Code. The other is per-role effort limits, which organization admins can set only on a Claude Enterprise plan. If `maxEffortLevel` and a per-role limit both apply to the same model, Claude Code uses whichever cap is lower.